`/workspace` is the default base directory of the Claude Code self-hosted runner, used when `claude self-hosted-runner` is started without `--base-dir`. The base directory is where the runner checks out repositories and creates per-session directories. This default works only if `/workspace` already exists and is writable, or if you start the runner as root. A runner that can't create or write to its base directory doesn't register with its environment; it exits at startup with an error that names the directory. Self-hosted environments are a public beta on Team and Enterprise plans.